StudyFetch gives teachers three capabilities, according to Anthropic's case study on the Claude-powered platform: they can track student progress, assign targeted study materials and receive AI-powered analytics on class performance. CEO Esan Durrani said, "Teachers have embraced StudyFetch beyond our expectations," and he reported that they were asking for more ways to bring AI-powered feedback and analytics into their teaching.